**What happens to my request if the advisor model call fails?**

*I'm adding the advisor tool to a Claude Messages API agent. If the second model falls over mid-generation, do I need a retry wrapper around the whole request?*

An advisor failure doesn't fail the request. With the advisor tool (beta, header `advisor-tool-2026-03-01`), the executor, meaning the model named in your request, consults a stronger advisor model server-side. When that consultation fails, the error is delivered inside the `advisor_tool_result` block:

```json
{
  "type": "advisor_tool_result",
  "tool_use_id": "srvtoolu_abc123",
  "content": {
    "type": "advisor_tool_result_error",
    "error_code": "overloaded"
  }
}
```

The executor is handed that error and keeps working with no further advice. To notice these failures, look through the response content for a result whose `content.type` is `advisor_tool_result_error`.